Picking a model from the following seven keeps a project covered on either Bedrock list for classifier refusals: Claude Haiku 5.5, Claude Sonnet 5.5, Claude Opus 5, Claude Opus 5.5, Claude Mythos 5.1, Claude Fable 5 and Claude Fable 5.1. The feature refers to Messages API requests that a safety classifier declines, signaled by the `stop_reason` value `refusal`. These models are the common ground of Amazon Bedrock (bedrock-runtime) and Amazon Bedrock, and the latter extends the set by Claude Mythos 5 alone.